**The `plugin_version` object**

`plugin_version` is the `type` of the JSON object that Create Plugin Version (`POST /v1/organizations/plugins/{plugin_id}/versions`) returns with HTTP 200. It describes the stored version through these fields: `id`, `components`, `content_scan`, `created_at`, `created_by`, `description`, `display_name`, `manifest_version`, `plugin_id`, `reach`, `release_notes`, and `type`. Seeing which version the Plugin serves requires reading the Plugin back. The endpoint belongs to the Plugins API, available to Claude Enterprise organizations only and not to Claude Platform (Claude Console) organizations or organizations with HIPAA readiness enabled.